Halving the allowed reply length looked like an easy saving for a startup whose Claude agent converts legacy payroll scripts to Python. Since the change, more conversions die unfinished and spending has not dropped as hoped.

The setting they lowered, `max_tokens`, caps one response invisibly to the model, so Claude does not economize to fit under it. Turns that needed the extra room are discarded and still billed. Retrying rarely rescues them: at the same cap most capped attempts fail again, and a retry at a higher cap means also paying for the wasted attempt.

The team should restore a roomy `max_tokens` and save money with effort instead. The effort parameter governs how much thinking, tool calling and self-verification the model does, and the model can see it. Lower effort usually costs less per task, with an accuracy loss that depends on the task and the model.